During a live charity auction, organizers want to push operator instructions, such as "bidding on lot 12 has closed", into agent sessions that are already underway. The auction platform uses a self-hosted Claude Managed Agents server.

`system.message` events fit this need, and the `system_message_supported` field of the model's `models.settings` entry controls whether sessions on that model accept them.

Check one thing before setting it to `true`: the inference provider must accept a message with the `system` role on this specific model. Get that confirmation first, because a wrong guess does lasting damage. If the provider refuses such a message, each session that received the event fails on every later turn. Changing the field back to `false` doesn't bring those sessions back; their later turns keep failing.